**Questions and answers on the reach of Workflow Builder for GoHighLevel**

*Does the plugin handle only workflows?*
No. The Claude marketplace listing for Workflow Builder for GoHighLevel says users get all MakeBox tools for GoHighLevel. It counts more than 700 actions, for contacts, conversations, calendars, deals, invoices, emails, social posts, AI agents and more.

*What does the plugin connect to?*
It includes a connector called Makebox Ghl, and that connector connects to `mcp.makebox.ai`.

*Is a separate MakeBox plan needed for each tool or plugin?*
According to the listing, a single MakeBox plan covers all the tools and all MakeBox plugins for GoHighLevel.

*Which skill covers the parts of GoHighLevel outside workflows?*
That is the role of `more-gohighlevel-tools`. It reads or changes any part of GoHighLevel other than workflows, and it can show everything MakeBox can do there. Its description says to use it when no other installed skill fits.

*How can someone see which automations they already have?*
The `explain-automations` skill lists the workflows and automations in a GoHighLevel location. It can then take one of them and explain in plain words what it does, one step at a time.

*How do those two skills divide the work?*
A request to list or explain workflows goes to `explain-automations`. A request about another area of GoHighLevel, with no better-fitting skill installed, goes to `more-gohighlevel-tools`.